**Auto mode in Claude Code rejected a tool call. Can a hook let Claude try again?**

I return a retry flag from my hook, and sometimes it seems to do nothing.

**Answer:** It can, with one exception that may explain what you see. The `PermissionDenied` hook event fires when auto mode denies a tool call. A hook on that event tells the model it may retry the denied call by returning JSON with `hookSpecificOutput.retry: true`.

The exception involves the classifier's verdict. `PermissionDenied` also fires for denials where the classifier produced no verdict, and in those cases Claude Code ignores `retry`. Your hook still runs, but the flag has no effect. Even when honored, the flag says the model may retry, so it grants permission to try again.